**Q: I assumed Linear webhooks only cover issues and comments. If I want one for projects or documents, am I out of luck?**

No, that assumption is mistaken. Linear's `webhookCreate` mutation has a `resourceTypes` input, and according to the `linear-api` skill's reference in Anthropic's claude-tag-plugins repository it accepts ten values: `Issue`, `Comment`, `Project`, `Cycle`, `IssueLabel`, `Reaction`, `ProjectUpdate`, `Document`, `Attachment` and `User`.

Both of the kinds you asked about are on that list, as `Project` and `Document`. A separate value, `ProjectUpdate`, corresponds to the status-update posts written on a project. Labels appear under the name `IssueLabel`, not a bare `Label`, so use that exact spelling when you set `resourceTypes`.